**A pairing conversation: imported Claude histories on two clouds**

**Mira:** We're taking over chat histories that another organization generated, thinking blocks included. Some continue on Claude Platform on AWS, some on Microsoft Foundry (hosted on Azure). Will Claude use that old reasoning?

**Teo:** That's what preserved thinking determines: whether a model can use a thinking block sent back from an earlier turn. Which models are we calling?

**Mira:** Claude Opus 5.6 on AWS, through Managed Agents.

**Teo:** It's listed. Claude Platform on AWS has preserved thinking in Managed Agents and the Messages API for Claude Fable 5.2 and 5.1, Claude Opus 5.6 and 5.5, Claude Sonnet 5.6 and 5.5, and Claude Haiku 5.5. No Claude Mythos model appears.

**Mira:** Can I assume the same for Azure?

**Teo:** No. Azure-hosted Foundry has it in the Messages API for Claude Opus 5.5, Claude Sonnet 5.6, Claude Sonnet 5.5, and Claude Haiku 5.5. That's four models, against nine on Foundry hosted on Anthropic.

**Mira:** Claude Sonnet 5.6 there, then. What about the blocks being someone else's?

**Teo:** On both platforms your account means your organization, so these came from another account. One rule to plan for: should that account no longer be in good standing, the API can drop its thinking blocks.

**Mira:** With an error?

**Teo:** No, that drop leaves the request working. The answer arrives without the dropped reasoning.

**Mira:** Does it reach both of our models?

**Teo:** Yes. It applies to requests to Claude Opus 5.6, 5.5, and 5, Claude Sonnet 5.6 and 5.5, Claude Haiku 5.5, and the Claude Fable and Claude Mythos models.